# Worked example: weeks 3 and 4 of a Claude Code champion's month

Priya is her team's Claude Code champion, the engineer who shares her prompts and fields questions about the tool. Her `#claude-code` channel and weekly thread are already running, and she is loosely following the thirty-day playbook from the Claude Code champion kit, which is meant to be adjusted freely.

**Week 3.** Priya offers short pairing sessions to three colleagues who are getting started, in line with the playbook's two or three. Each person gets a single fifteen-minute session on their own code. She skips a presentation because one successful outcome on a colleague's real task is more convincing. She also gathers the most common questions and answers into one FAQ message and pins it. The signal she watches for is repeat usage, meaning the same colleagues come back instead of trying Claude Code once and stopping.

After a session, Tomás asks how to become properly effective with the tool. Priya does not write him a course. A champion is the warm introduction, not the onboarding program, so she sends him to the official Quickstart and Common workflows pages. Their short sections cover features that are useful but hard to find unaided.

**Week 4.** Priya looks for a second champion. Dana has asked her more questions than anyone else, and the most frequent asker is usually ready for the role. Priya forwards Dana the kit, and they divide the channel responsibilities. She then sends her lead a brief summary of what is working and what is not. An administrator would be an equally suitable recipient.

The final check is in the channel history, where several recent questions have been answered by people other than Priya.